**Shift handoff: returning our Docker Compose stack of self-hosted Claude Managed Agents to 0.18.0**

*Done*

- Read `CHANGELOG.md` in the new release's archive, which lists extra work for going back from each release, and added that work to our preparation steps.
- Looked up rollback steps in the new archive's documentation for each setting we added after upgrading. TLS for the egress gateway has to be undone while the new release still runs, so that is finished and recorded.
- Copied `.env` and `compose.config.yaml` out of the new Compose directory. Keep these copies: a repeated upgrade overwrites the originals, which might be our only copy of a secret.

*To do in the old Compose directory, where the stack ran before the upgrade*

- Make the rollback edits in that directory's `.env` and `compose.config.yaml`.
- Repeat the server's current memory limit on the server's service in the old `docker-compose.yml`.
- Copy our raised `limits.max_event_read_bytes` value. `limits.max_model_request_bytes` needs the same treatment if anyone raised it. A session that has outgrown the old release's limits ends permanently at its next turn. (If the target ever changes to 0.16.x or earlier, leave both settings out; those releases won't start with either.)

*To do outside the files, because the target is 0.18.0 or earlier*

- Firewall and identity provider: the old release ignores an environment's own list of hosts and any changes to what a role may do, so those limits have to be enforced there.
- PgBouncer: we run 1.26 in transaction mode. The old release can stall behind 1.26 or later in that mode, so we leave transaction mode.